The usage endpoint of the Usage and Cost Analytics API reports token usage, and it takes the same parameters as a cost request grouped by claude.ai project or project tag. Those groupings are in beta and limited to Claude Enterprise organizations with access to project tags. Rows from the usage endpoint carry a `usage` field where cost rows carry `cost`. The C# and Go SDKs capitalize the two fields as `Usage` and `Cost`.